When a key downloads a plugin from a member's personal marketplace through Anthropic's Plugins API (Claude Enterprise only), an entry may appear showing which key was used, which plugin and version it fetched, and which member was involved. The entry can be missing: it depends on activity events being captured for the plugin's organization, is not guaranteed under that condition either, and its absence never blocks the download. On the Compliance API activity feed, this entry for a Download Plugin Version Archive call is named `claude_plugin_archive_accessed`.